Custom instructions can be supplied both for the security scan and for the filtering of false positives, meaning reported issues that are not real vulnerabilities. The Claude Code Security Reviewer GitHub Action supports both kinds. Anyone looking for details on how to configure them will find the documentation in the anthropics/claude-code-security-review repository, in the folder named `docs/`.